A database administrator wants a table that mirrors the labels defined for his firm's Claude projects, and he needs column names before running anything.

The example response of List Project Tag Values, the Claude Admin API endpoint that returns the values on a project tag key's list, shows what one item in `data` looks like:

```json
{
  "archived_at": "2019-12-27T18:11:19.117Z",
  "created_at": "2019-12-27T18:11:19.117Z",
  "project_tag_key_id": "project_tag_key_id",
  "type": "project_tag_value",
  "value": "value"
}
```

That gives five fields: the timestamps `archived_at` and `created_at`, then `project_tag_key_id`, `type` with the value `"project_tag_value"`, and `value`. He can model his columns on them. Archived values are returned only when the request sets `include_archived` to `true`, because that parameter defaults to `false`. The Admin API for project tags is in beta for eligible Claude Enterprise organizations.